Fallback credit targets applications that cache long conversations or long system prompts on the Claude Messages API. Prompt caches belong to individual models. When a refused request is retried on a fallback model, the conversation gets written into that model's cache, and a write is priced higher than a read. Sending the fallback credit token from the refusal changes this: whatever the first model read from its cache is billed at the read price. The feature is in beta and requires `fallback-credit-2026-07-01` on the first request and the retry.